`session.status_run_started` is the webhook that Claude Managed Agents (beta) sends each time a session's status changes to `running`, not only the first time. Its counterpart on the session's event stream has a different name, `session.status_running`. A similar mismatch applies to `session.status_idled`, which matches the stream's `session.status_idle` and means the agent is awaiting input, for example a tool permission approval or a new user message.